The standard agentic loop for client tools on the Claude API opens with a request that holds the `tools` array and the user message. From then on it is a `while` loop on the response's `stop_reason`, shown here as pseudocode:

```
send request (tools array, user message)
while stop_reason == "tool_use":
    run the tools and continue the conversation
```

Every other value makes the condition false and ends the loop. Examples are `"end_turn"`, `"max_tokens"`, `"stop_sequence"` and `"refusal"`.